**The handler argument of `NewBetaToolFromJSONSchema`**

The third argument of `toolrunner.NewBetaToolFromJSONSchema`, in the Anthropic Go SDK's beta tool runner, is the handler. It receives a `context.Context` and the typed input struct, here a `GetWeatherInput` with a `City` field, and returns `(anthropic.BetaToolResultBlockParamContentUnion, error)`. A text result goes in the union's `OfText` field as a pointer to a `BetaTextBlockParam`.

```go
func(ctx context.Context, input GetWeatherInput) (anthropic.BetaToolResultBlockParamContentUnion, error) {
    return anthropic.BetaToolResultBlockParamContentUnion{
        OfText: &anthropic.BetaTextBlockParam{
            Text: fmt.Sprintf("The weather in %s is sunny, 72°F", input.City),
        },
    }, nil
}
```